**Turning off telemetry and auto-updates for Claude Code in a dev container**

*Where do I set env vars for every Claude Code session in our container? I want telemetry and auto-update off. Any side effects?*

Put them in `containerEnv` in `devcontainer.json`:

```json
"containerEnv": {
  "CLAUDE_CODE_DISABLE_NONESSENTIAL_TRAFFIC": "1",
  "DISABLE_AUTOUPDATER": "1"
}
```

The first variable opts out of telemetry and error reporting. The second stops Claude Code from updating itself after install.

There is one side effect to weigh. `CLAUDE_CODE_DISABLE_NONESSENTIAL_TRAFFIC` switches off feature-flag evaluation as well. Remote Control and the other features that need feature-flag fetching depend on that evaluation, so sessions in the container can't use them while the variable is set.